**No key of your own yet?**

A missing encryption key doesn't block you, because a workspace with no customer key uses one that Anthropic manages. A missing bucket does block you, since customer-owned storage is a requirement. That split applies to Enterprise Frontier Safeguards, a beta offering on Claude Platform. When you are ready to add the bucket, and a key if you want one, open Data retention in the Claude Console and make sure the selection at the top reads **Organization**.